# Checklist: porting the Acme prompt pattern to your own Claude support bot

Use this list when you adapt Anthropic's Python car insurance chatbot (Claude API, Claude Opus 5.6) to another business. All the strings go in `config.py`.

**1. Split product knowledge by subject.** Acme separates `STATIC_CAR_INSURANCE` from `STATIC_ELECTRIC_CAR_INSURANCE`, and each body sits inside `<static_context>` XML tags. A constant of your own, with a name you choose, has the same shape:

```python
STATIC_YOUR_PRODUCT = """
<static_context>
(facts about one product line)
</static_context>
"""
```

**2. Write no fewer than 4–5 good sample chats.** Do this after the static text is finished. The samples steer how Claude responds.

**3. Follow Acme's sample layout.** Its `EXAMPLES` string opens with a lead-in line and numbers each exchange through `<example 5>`. `H:` precedes the customer's words and `A:` precedes the assistant's:

```python
EXAMPLES = """
Here are a few examples of how you can interact with customers:

<example 1>
H: (customer message)

A: (ideal reply)
</example 1>
"""
```

**4. Rewrite the guardrails for your policies.** Guardrails are the dos and don'ts of the conversation. Acme's `ADDITIONAL_GUARDRAILS` numbers five of them:

1. Give information only on the insurance types Acme lists.
2. Say politely that an unlisted type isn't provided.
3. Avoid speculation about future products or company plans.
4. Make no unauthorized promises or agreements, and supply only information and guidance.
5. Leave competitors' products and services unmentioned.

The first rule refers to the listed offerings, so check that your static text contains a complete product list.